**Every tool call refused late in a long session**

Kwame spent a full day migrating a database layer in one Claude Code conversation with auto mode on. Near the end, each tool call that went through the safety check was denied, even routine ones. His habit became abandoning the session and explaining everything again in a new one.

His symptom matches a case that Claude Code 2.1.302, released October 16, 2026, improved. In auto mode with the server-side classifier, a conversation could grow too long for the safety check, and every checked tool call was then denied. From 2.1.302, such a conversation is compacted instead, meaning its earlier content is condensed into a summary.

Kwame can run `claude --version` to see whether he has the release. The improvement was specific to the server-side classifier.